**Unset `autoPort` before Claude Desktop v2.37337.0**

`autoPort`, the field in `.claude/launch.json` that handles port conflicts for Code tab preview servers, had a different default behavior before Claude Desktop v2.37337.0. When the field was unset and the preferred port was in use, Claude asked whether the server needed that exact port and then saved the answer in `launch.json`. From v2.37337.0, the server instead gets the next free port, apart from one exception involving package manager scripts whose port is hardcoded or that Claude can't inspect.